**Questions and Answers: Claude in Cox Automotive's Dealer Products**

Two of the Cox Automotive products in Anthropic's case study serve car dealers: VinSolutions CRM and Dealer.com managed services. Both use Claude in Amazon Bedrock.

**What does Claude do in VinSolutions CRM?**
VinSolutions CRM is a customer relationship management platform that handles dealer-consumer communications. With Claude, it generates personalized emails and texts based on real consumer shopping interests.

**How are vehicle details in those messages kept accurate?**
The system checks vehicle information against Cox Automotive's proprietary database.

**What changed after Claude was added?**
The case study reports that consumer lead responses and test drive appointments through the VinSolutions CRM platform more than doubled.

**What does Claude do for Dealer.com managed services?**
It creates blog posts and landing pages for dealer websites, optimized for search engines (SEO).

**Does the content sound the same for every dealership?**
No. It maintains each dealership's unique voice and can be tailored for specific audiences.

**How much faster is the content produced?**
Blog posts and landing pages previously took multiple days to produce manually. According to the case study, the managed services platform achieved same-day deliverables for both while maintaining SEO performance.

**How much content had been produced?**
At the time of the case study, the count stood at more than 9,000 client deliverables.